On Claude Code versions before v2.1.199, a session signed in with a claude.ai subscription lost its turn the first time the API applied a short-lived throttle, and only API key and Enterprise sign-ins tried the request again. Since v2.1.199, every authentication method gets automatic retries with backoff, and the error is shown only after them. The throttle in question is unrelated to plan quota and appears as `Server is temporarily limiting requests`.